# Connector Request Blocks in the Connectors API

Members of a Claude Enterprise organization can ask for a connector that appears in the connector directory, and the Connectors API of the Claude API represents those asks as a Connector Request. A Connector Request Block is the object that stops the organization's members from asking for one directory connector. Its type is `BetaConnectorRequestBlock`. The block carries no ID of its own, and it is addressed by `directory_connector.id`, the ID of the connector that it covers.

The Set Connector Request Block endpoint creates a block:

```
POST /v1/organizations/connector_request_blocks/{directory_connector_id}
```

One call blocks one directory connector for the whole organization. The endpoint works whether or not any member has asked for the connector, so an administrator can block a listing before anyone requests it.

Setting a block has two effects on members. They can no longer ask for the connector, and every member who was waiting on it is denied, just as the Deny Connector Request endpoint would deny them. The `status` of the Connector Request plays no part, because the block is set whatever that status is.

Timing differs in one case. When the organization has enabled the connector, a block on it takes effect once the connector is removed.

The Connectors API is in beta, and every request to this endpoint needs the header `anthropic-beta: ce-connectors-2026-09-16`. Only Claude Enterprise organizations can use the API. It is unavailable to Claude Platform (Claude Console) organizations and to organizations with HIPAA readiness enabled.